While moving a crossword-hint service from blocking calls to non-blocking ones, a Java developer hits a compile error: the variable that held the piece-by-piece reply no longer has the right type.

In the Anthropic Java SDK, `messages().createStreaming(params)` returns a different type for each kind of client. A synchronous client yields `StreamResponse`, and an asynchronous client yields `AsyncStreamResponse`. Both belong to the `com.anthropic.core.http` package. The chunk type stays the same: every piece of a message stream is a `com.anthropic.models.messages.RawMessageStreamEvent`.

```java
import com.anthropic.core.http.StreamResponse;
import com.anthropic.models.messages.RawMessageStreamEvent;

// Synchronous: StreamResponse
try (StreamResponse<RawMessageStreamEvent> streamResponse =
         client.messages().createStreaming(params)) {
    streamResponse.stream().forEach(chunk -> IO.println(chunk));
}

// Asynchronous: AsyncStreamResponse
client.async().messages().createStreaming(params)
    .subscribe(chunk -> IO.println(chunk));
```

In this code, `client` is an `AnthropicClient` and `params` is the request's `MessageCreateParams`. On JDKs before 25, `System.out.println(...)` stands in for `IO.println(...)`.